A customer success lead connects an AI assistant to Zoom, grants the permissions the app asked for, and still gets little of use when searching past calls for recaps. A coworker suggests that turning on Zoom's AI features would fix it and make the permissions unnecessary.

The coworker is wrong about the permissions. The zoom-mcp skill in the Zoom plugin for Claude (anthropics/knowledge-work-plugins) states that Zoom AI Companion features such as Smart Recording and Meeting Summary are feature prerequisites for useful semantic retrieval and recap-linked content through the Zoom MCP server, the surface Zoom hosts over the Model Context Protocol. The skill adds that these features "do not replace the required OAuth scopes," the named permissions an app is granted. The lead needs both, so she checks that Smart Recording and Meeting Summary are on and keeps the scopes in place.